**Q: What does "was stopped while the respawn was in flight" mean in Claude Code? I only tried to open a background session.**

You opened a background session whose process wasn't running, so Claude Code began restarting (respawning) it. During that restart, another Claude Code process stopped the session, for example `claude stop` run in a different terminal. The stop holds, and you see:

```text
Session <id> was stopped while the respawn was in flight
```

If you stopped it yourself, there is nothing left to do, because the session stays stopped. If you didn't intend the stop, open the session's row again in agent view, or restart it from the shell:

```bash
claude respawn <id>
```